OpenAI's `x-ratelimit-limit-requests` header has a different counterpart on the Claude API. The OpenAI SDK compatibility layer does not return it, and the request limit appears in `x-ratelimit-requests` instead. This matters to code that reads response headers directly. The rate limits for calls through the layer follow Anthropic's standard limits for the `/v1/messages` endpoint.